Setting `scheduler.max_concurrent_turns` (`CMA_SCHEDULER__MAX_CONCURRENT_TURNS`, minimum `1`) on a self-hosted Claude Managed Agents server with `store.backend: postgres` fixes three numbers. The first is the most turns that the server runs at once. The second is the count of extra slots that only subagent turns can use: a quarter of the value, with a floor of `4`. The third is a separate limit for workflow agents, equal to the value. The default of `128` yields 128 turns plus 32 subagent turns.